The Product Management plugin is optional when writing a PRD (product requirements document) in Claude Cowork. It supplies the `/write-spec` skill, which interviews the product manager and drafts a structured PRD, but the task does not depend on it. If an admin manages plugins and this one is not available yet, the user skips the plugin step. A plain prompt that tells Cowork to interview the user first and then draft the PRD works without it.